# How to give Claude Tag access to an external system, narrowly

Freshly set up, Claude Tag (Claude in Slack) can read and post in the channels it has been added to and can search public channels by keyword. It can't touch your external systems until someone adds Claude Tag connectors. These steps assume an Anthropic-hosted environment.

1. **Find the right person.** An Owner or a Claude Tag admin adds the connectors.
2. **Decide where the connector applies.** The admin picks the reach, from every channel down to a single channel. If only the on-call team needs the monitoring tool, apply its connector to that team's channel alone.
3. **Name the hosts with care.** In an Anthropic-hosted environment, a credential travels only to the hosts you named when you added it.
4. **Narrow the credential where the task allows.** You can restrict it to one host, to one path prefix, or to read-only methods. For a connector that Claude uses only to look things up, read-only methods fit the job.
5. **Check the value before you save.** The credential setup screens are write-only, so a saved credential isn't displayed again.
6. **Know what to look for afterward.** In channels Claude acts under its own service accounts. The connected system sees the agent's account, so actions Claude takes there are attributable to that account.